# Worked Example: Using One Step of the Scientific Problem Selection Skill in Claude Code

A postdoctoral researcher is a year into a project when the central experiment stops producing usable results. She has to decide whether to continue, change approach, or move to a different question. She already works in Claude Code, so she installs the Scientific Problem Selection skill there.

## Installation

She runs two plugin commands, first adding the marketplace and then installing the skill from it:

```
/plugin marketplace add anthropics/life-sciences
/plugin install scientific-problem-selection@life-sciences
```

## Why the skill fits her situation

The Scientific Problem Selection skill is designed to collaborate with scientists on three kinds of work: identifying new problems, weighing the likelihood of success against the potential impact of research directions, and pivoting strategically when a project hits a roadblock. Her case is the third. The skill gives her a way to work through it without relying solely on intuition or ad hoc mentorship.

## Choosing where to enter

The workflow includes generating ideas with structured "intuition pumps," assessing risk through assumption analysis, selecting appropriate success metrics, fixing parameters strategically, and navigating decision trees when a project meets adversity. She does not have to begin with idea generation, because the skill can be used for any single step of the process. The decision-tree step matches her stalled experiment, so she asks Claude to work through that step with her.

## If she starts over

Should she decide to leave the project and look for a new problem, the same skill can serve as an end-to-end collaborator across the whole process, beginning with ideation.